**Response streams that go silent for 5 minutes**

Five minutes without any events on a response stream led Claude Code to abort and retry, by default and on every provider, starting with version 2.1.196 on June 29, 2026. Setting `CLAUDE_ENABLE_STREAM_WATCHDOG=0` switched this behavior off. The mechanism responsible is called the streaming idle watchdog.